**Q: I moved a colleague to a different IdP group so she'd get a new role in Claude, but she refreshed the page and her role is the same. Shouldn't it update instantly?**

It doesn't update instantly, and what's needed depends on your provisioning mode. With just-in-time (JIT) provisioning, which works at login, she has to log out and log back in before the group-based role change takes effect. With SCIM directory sync, click "Sync" to prompt an immediate sync, or wait for the automatic sync cycle to pick up the change. Both behaviors hold for Claude organizations and for Claude Console organizations.